Turning thinking off on Claude Sonnet 5.5 takes a different value from `disabled`, which the Claude API rejects for this model with HTTP 400. A developer can either keep thinking on at a lower effort or use the model's own off setting. That setting has three conditions: effort is `high` or lower, `thinking` holds no additional field, and effort is not changed per message. The setting is `between_tools`:

```json
{"thinking": {"type": "between_tools"}}
```